Budget season at a hotel reservations company brings one question from the CFO: what has Claude Code done for engineering? The tooling lead has been collecting anecdotes in a slide deck.

The Claude Code Analytics API, part of the Admin API, replaces those anecdotes with daily aggregated metrics: sessions, lines added and removed, commits, pull requests, and estimated cost per model. That data supports executive dashboards on development velocity, productivity trends for individuals and teams, spending reports that allocate cost by team or project, a view of who gains the most from Claude Code, and ROI figures for expanding adoption.

Each request covers one UTC day:

```
https://api.anthropic.com/v1/organizations/usage_report/claude_code?starting_at=2025-09-08
```

A Console Admin API key works for authentication; keys scoped to a single workspace don't. Only usage authenticated against the company's Claude Console organization appears.